# Annotated Script: Classifying a Chess Opening in Ruby

The script below calls the Claude API through the Claude Ruby SDK and receives a typed object. It relies on structured outputs, a stable feature in which Claude's reply follows a schema. Letters in the comments match the notes, and `client` stands for an SDK client created earlier.

```ruby
class NamedLine < Anthropic::BaseModel
  required :title, String
end

class Opening < Anthropic::BaseModel                              # A
  required :side, Anthropic::EnumOf[:white, :black]               # B
  required :variation, Anthropic::UnionOf[NamedLine, String]      # C
end

message = client.messages.create(
  model: Anthropic::Model::CLAUDE_OPUS_5_6,                       # D
  max_tokens: 1024,
  messages: [{ role: "user", content: "Classify the Sicilian Defence" }],
  output_config: { format: Opening }                              # E
)

opening = message.parsed_output                                   # F
```

**A.** Inheriting from `Anthropic::BaseModel` is the first of three stages: it describes the shape of the answer.

**B.** `Anthropic::EnumOf` makes an enum field. Its bracketed list holds the allowed values, here `:white` and `:black`.

**C.** `Anthropic::UnionOf` accepts alternative types, and the schema represents them with `anyOf`. A variation may be a `NamedLine` object or a string.

**D.** The model is identified with a constant from `Anthropic::Model`. `CLAUDE_OPUS_5_6` selects a model, `claude-opus-5-6`, that supports structured outputs.

**E.** The second stage hands the class itself to `client.messages.create` as `format:` within `output_config:`, next to `model`, `max_tokens` and `messages`.

**F.** In the third stage, `message.parsed_output` yields the response as an `Opening` object.